Freelance front-end developer Marek is two days from delivering a Zoom diagnostics page for a conference organizer. The checks already run, and he is tempted to skip the code that tidies up afterward so he can finish the styling.

That is the wrong thing to cut, according to the Probe SDK validation notes in the partner-built Zoom plugin for Claude (repository anthropics/knowledge-work-plugins). Among the patterns confirmed against the `zoom/probesdk-web` sample, the notes state: "Cleanup and stream lifecycle methods are critical for stable page behavior."

The reason they give is the stability of the page itself. Marek should treat the Zoom Probe SDK's cleanup and stream lifecycle methods as a required part of the build, alongside `Prober` initialization and the staged diagnostics that come after it.